The MCP inspector can obtain an OAuth access token for testing the beta MCP connector, which links the Claude Messages API to Model Context Protocol (MCP) servers. It requires Node.js and starts with:

```bash
npx @modelcontextprotocol/inspector
```

1. For **Transport type**, select **SSE** or **Streamable HTTP**.
2. Enter the MCP server's URL.
3. Click **Open Auth Settings**.
4. Click **Quick OAuth Flow** and authorize.
5. Click **Continue** until **Authentication complete** appears.
6. Copy the `access_token` value into the `authorization_token` field of the server configuration.